**My Azure workload gets a 401 "Authentication failed" from the Claude API token exchange and nothing else. Where's the actual reason?**

The response is opaque: when a Workload Identity Federation exchange of a Microsoft Entra token fails at `POST /v1/oauth/token`, you get a `401` `authentication_error` with the message `Authentication failed`. The deny reason is shown in the Claude Console, on the authentication history page at `platform.claude.com/keys/workload-identity?tab=history`. Read the reason there first. After that, decode the token that Entra issued to your workload and inspect its claims, comparing values such as `iss` and `aud` with the federation issuer and federation rule you registered with Anthropic.